**Q: An agent is halfway through a long task. If I bring the Compose stack up again to pick up the restored idle cleanup limit, does its sandbox survive?**

It doesn't. On a Docker Compose deployment of self-hosted Claude Managed Agents, this command applies the `CMA_SANDBOX_WORKSPACE_KEEP` change in `.env`, and it also stops running sandboxes:

```bash
docker compose up --build -d
```

Let the task finish, and wait until no session at all is running. Then run the command in the Compose directory of the release that is currently running. Use the waiting time to copy files: idle cleanup deletes `/workspace` files of sessions idle beyond the limit, days with cleanup off after the rollback count as idle time, and deletion can happen within minutes of applying the limit.